Stepping through the callback handler of a bike-shop repair-estimate app, a developer pauses on a breakpoint, takes a phone call, and resumes eight minutes later. The token request fails with `invalid_grant`.

A Claude Platform OAuth (beta) authorization code lasts 5 minutes and works once. The exchange goes to `https://auth.claude.com/v1/oauth/token` with these parameters:

- `grant_type` set to `authorization_code`
- `code` from the callback
- `redirect_uri`, the same one sent in the authorization request
- `code_verifier`, the PKCE verifier behind the earlier `code_challenge`
- `client_id`, `client_assertion_type`, and `client_assertion`

Reloading the old approval link won't produce a new code. Its `request_uri`, issued by the pushed authorization request (PAR) endpoint, is also single use and lasts 10 minutes. Each debugging pass starts with a new pushed authorization request.